A .NET developer joining a telepresence project needs sample code for WPF and a list of error codes, and wants to know where each lives in the team's Zoom guidance.

The Zoom plugin's `video-sdk/windows` skill, covering the Zoom Video SDK for Windows, sorts its documents into four folders:

- `concepts/`: the architecture pattern, the 5-level singleton hierarchy, and Canvas vs raw data.
- `examples/`: working code for session join, video rendering, screen share subscription, YUV420 and PCM capture, virtual camera and mic, cloud recording, command channel, transcription, and Win32/WinForms/WPF integration with C++/CLI wrapper patterns.
- `troubleshooting/`: the message loop, build errors and common issues.
- `references/`: API hierarchy and error codes, delegate methods, and official samples.

For WPF he opens `examples/dotnet-winforms/README.md`; for error codes, `references/windows-reference.md`.